A release is a week away, and Ingrid's manager has noticed that parts of the app have almost no tests. One parser is untested, one feature isn't built yet, and the coverage report looks thin.

The Claude Code prompt library has a prompt for each case. For existing code, ask Claude Code to write, run and repair:

```text
write tests for app/parsers/feed.py, run them, and fix any failures
```

For the unbuilt feature, drive the implementation from tests written first:

```text
write tests for the password reset flow first, then implement it until they pass
```

For the weak spots in the report, name the coverage file and a threshold:

```text
read coverage/coverage-summary.json and add tests for the lowest-covered files until each is above 80%
```

Ingrid changes the paths, the feature name and the 80% figure to fit her project before sending them.